A DevOps engineer is preparing to run several of Zoom's example chat bots and wants one template of settings and keys, so he does not have to guess names for each project.

According to the Zoom plugin's Team Chat samples reference, all the Zoom Team Chat sample applications use `.env` files, which hold environment variables, with a similar structure:

```bash
# Authentication
ZOOM_CLIENT_ID=
ZOOM_CLIENT_SECRET=
ZOOM_BOT_JID=
ZOOM_VERIFICATION_TOKEN=
ZOOM_ACCOUNT_ID=

# Third-party APIs (if applicable)
ANTHROPIC_API_KEY=
UNSPLASH_ACCESS_KEY=

# Server
PORT=4000
NODE_ENV=development
```

There are three groups. Five `ZOOM_` variables cover authentication. Third-party keys such as `ANTHROPIC_API_KEY` and `UNSPLASH_ACCESS_KEY` appear only if applicable. Server settings are `PORT=4000` and `NODE_ENV=development`. The reference calls the structure similar across samples, so this block works as his starting template.